**`line.custom_id`: the key for matching batch results in Rust**

`line.custom_id` is the field on each result line in the Anthropic Rust SDK that repeats the identifier given to a request when the batch was built. Claude's Message Batches API returns results in any order, so a line's position does not tell which request it answers. Code links a result to its request through this field.

```rust
let mut results = batches.results(&batch.id).await?;
while let Some(line) = results.try_next().await? {
    let id = line.custom_id; // e.g. "request-2" may come first
    println!("[{id}]");
}
```